**Q: What exactly am I giving up on Claude's web fetch if our Microsoft Foundry deployment is hosted on Azure?**

Three features are missing: dynamic filtering, response inclusion and cache bypass. All three come with newer tool versions, and Azure-hosted deployments support only the basic version, `web_fetch_20250910`.

- **Dynamic filtering** (`web_fetch_20260209` and later) lets Claude write and run code to filter fetched content before it reaches the context window, which reduces token consumption.
- **Cache bypass** comes with `web_fetch_20260309`.
- **Response inclusion** control for agentic workflows is added by `web_fetch_20260318`.

Basic fetching of webpages and PDFs remains available through the Messages API on all models. Foundry deployments hosted on Anthropic support all web fetch versions.